**Two triggers for a `max_tokens: 0` call: startup and schedule**

A `max_tokens: 0` call to the Claude Messages API reads the prompt, writes the cache at any `cache_control` breakpoint, and returns with no output. Applications typically fire it at one of two moments: when they start, or on a scheduled interval. Real user requests follow once the call has completed, and by then the system-prompt prefix is already cached. The entry remains subject to the cache TTL, which is 5 minutes by default.